A travel booking company calls the Claude API from services in several languages. One engineer wants each service to log how much of its prompt was reused from earlier requests. She pasted the Python line into the Go service and it failed to compile.

The number she wants is the prompt caching read count, the tokens served from cache on a request. It sits in the response's usage data, and the Claude SDKs spell the accessor differently by language:

| SDK language | Accessor |
|---|---|
| Python, TypeScript, Ruby, Rust | `response.usage.cache_read_input_tokens` |
| PHP | `$message->usage->cacheReadInputTokens` |
| Go, C# | `resp.Usage.CacheReadInputTokens` |
| Java | `.usage().cacheReadInputTokens()` |

For the Go service, the fix is `resp.Usage.CacheReadInputTokens`, and a C# service uses that same form. Each accessor returns the same API field, `cache_read_input_tokens`.